**Q: How does Ramp decide where it's safe to let agents write more code, and what is it preparing for?**

The test is the worst case. Ramp CTO Rahul Sengottuvelu said in an Office Hours conversation with Boris Cherny, creator of Claude Code, that Ramp keeps looking for cases where it knows for sure that the effects of something like a bug in the code would be extremely constrained, while there is still an upside. Ramp was finding more problems of that kind and applying agents to them. On preparation, he said Ramp was expecting a massive increase in productivity, especially with the next few models, and so was readying its verification loops, particularly CI and CD.